Usage credits fund the work that Claude Tag does in Slack channels. Claude Tag is Claude working in a team's channels, and that channel work draws from the Claude organization's usage balance. On a Team plan, credits are a prerequisite: nothing runs until they are loaded. An organization that has none can buy them at `claude.ai/admin-settings/usage`.